**`sshHostAllowlist` not matching expectations on a device**

`sshHostAllowlist` controls which hosts Claude Desktop may reach in an SSH remote session, but a device can end up applying a different list from the one its administrator has in mind. Two checks cover this case. Find out which configuration source supplies the allowlist to that device, and find out whether the device has moved to an admin console organization.